**Python SDK: how do I retrieve a single Claude Tag Bundle target? Not sure which ID goes where.**

The target ID is the positional argument, and the Bundle ID goes in the `bundle_id` keyword:

```python
import anthropic

client = anthropic.Anthropic()

target = client.beta.organization.claude_tag.bundles.targets.retrieve(
    "btgt_011CZkZpBv9yQd6wKhAr8MnU1CZkZwPd5fSj8tMxUr3ZcH",
    bundle_id="capp_011CZkZjLP1cWxj5EtMmdgbq",
)

print(target.type)
```

Here the `btgt_` value identifies the Bundle target, the record of one Bundle attached to one Slack channel or workspace, and the `capp_` value identifies the Bundle. Both are required, because a target doesn't hold its Bundle's ID. Don't pass a Slack channel or workspace ID as the first argument, since a target ID is never that value. The Claude Tag API is in beta and is available to Claude Enterprise organizations only.